**Q: The third node in our Docker Compose MCP tunnel (Claude Enterprise) lost its certificate. I figured setup is harmless to repeat, so I'd run it right there. Safe?**

It isn't. Setup belongs on the first host only. On an added host, meaning any host after the first, it can add a second certificate authority (CA) to the tunnel and replace that host's certificate.

Recover the node by copying the certificate from the first host. The exception is an install that uses your own server certificate: in that case, copy in your current certificate with the copy command from certificate setup. After the copy, create both containers again. If this is a research preview tunnel, the steps hold only for release 3.0.0 or later.